# Annotated setting: deferring an MCP server's toolset on the Claude API

The MCP connector attaches an MCP server's tools to a Claude API request. One setting keeps those definitions from loading up front:

```text
default_config: {defer_loading: true}
```

**What it addresses.** A tool definition that rides along on a request is input again on every turn. Connect a few MCP servers and the count reaches the hundreds.

**What goes beside it.** Deferred definitions sit behind tool search, the feature that loads a definition only when it is needed. Anthropic tried deferring the toolset while leaving the tool search tool out of the request, and in none of those runs did the model (an earlier one than the current generation) call the server's tools. Include the tool search tool whenever you defer.

**What stays outside it.** Leave the 3 to 5 most used tools loaded. Claude can then call them immediately, without a search.

**What it saved.** On that earlier model, deferring a public GitHub MCP server's toolset lowered run cost with no change in accuracy. A broader experiment on the same model gave an issue-triage agent its own two tools plus real definitions from public MCP servers, up to 502 tools in total:

- Everything loaded: cost followed the schema tokens per request, climbing from $0.55 to $1.02.
- Extras marked `defer_loading` behind tool search: $0.56, whatever the catalog size.

**What it did not fix.** Correctness was never the problem in that experiment. The model picked no wrong tool, and accuracy fell in the same range under both setups. Up to 502 tools, the case for deferring rests on cost.